One pull request, titled "stop touching history," bundles four repairs to a grant-writing assistant on Claude Opus 5.5. If answer quality dips after the merge, nobody will know which repair caused it, and backing one out means untangling the rest.

These repairs target preserved thinking, under which the Claude API invalidates `thinking` blocks that follow any edit to the system prompt, tools or earlier messages. Each fix belongs in its own diff, covering one cause or one attribution line. An attribution line is a single edit printed by the `prefix_diff.py` script, such as `messages[2] (user) content[1] (text) removed`. With one cause per diff, a revert is clean and the measured effect can be credited to that change.

The test is equally narrow. Re-run `prefix_diff.py` on the first-break pair (the two requests where the conversation first broke); the fix is right when that particular line has disappeared.